Rejected retries under fallback credit are free. Fallback credit is a Claude Platform beta (header `fallback-credit-2026-07-01`) in which a refusal can carry a credit token, and a retry on another model presents that token for cheaper cache billing. When the API rejects such a retry, nothing is billed for it. A retry that is served at the normal price is a different case: it is charged and is never credited afterward.